Two engineers at a bike-share company disagree about a ticket. One read a page titled "Claude Models on Google Cloud (Google managed)", the other read about "Claude Models on Google Cloud (Anthropic managed)", and the first insists that these are an old and a new label for one service.

They are two offerings. The Google managed name is what Claude on Google Vertex AI is now called. Google operates it as part of Google Cloud's Agent Platform, it has endpoints, a request format and a feature set of its own, and its SDK client is `AnthropicVertex`. The Anthropic managed name belongs to the Claude API run by Anthropic and reached through a Google Cloud project, with beta SDK clients such as Python's `AnthropicGoogleCloud`.

Before writing the rider-support bot, the team has to pick one offering and use that offering's client, since the endpoints and request formats differ.